**Counting screws from a thumbnail**

A hardware workshop's inventory app photographs open bins and asks Claude, via the Claude API, how many screws each holds. To save bandwidth the app sends 150-pixel thumbnails, some of them sideways. Counts differ from reality, and occasionally a part is described that is not in the bin.

Both symptoms match known limits of Claude's vision. Errors and hallucinations, meaning invented details, can occur when an image is poor in quality, rotated, or very small, under 200 pixels. Separately, counts of objects are estimates that may be off, and a large quantity of small items is the hardest case.

The developer switches to clear, upright photos well above 200 pixels, which addresses the first issue. For the second, the app presents Claude's figure as a rough stock level, and staff count by hand whenever an exact number is needed.